**Error code `external_storage_in_use`**

`external_storage_in_use` is the `error.details.error_code` that the Claude Admin API returns when you try to delete an External Storage whose bucket a workspace has used. An External Storage is Anthropic's record of your bucket for customer-owned storage in Enterprise Frontier Safeguards (beta). Detaching doesn't clear the error, since the status stays `active` or `draining` even after the last detach. Contact your Anthropic account team.